"Dim the stage lights to half," a theater technician types, and nothing changes on the rig. The developer had described a dimming operation to the agent and assumed that Anthropic's side would carry it out. No code of hers ever receives the request.

This is how custom tools work in Claude Managed Agents (beta, header `managed-agents-2026-04-01`). A custom tool is an operation that the developer defines, and Claude does not run it. The exchange has three steps:

1. During the session, the agent, on `claude-opus-5-6` in her case, calls the tool by emitting a structured request.
2. Her application receives that request and performs the operation against the lighting controller.
3. She returns the result to the session, and Claude uses it to continue the task.

Her fix is to write the code for steps 2 and 3, since the definition only tells Claude what it may ask for.